One locked export file or one absent custom field should not stop a whole data consolidation run. An export that someone has open and locked gets identified by name, and the remaining files are still processed. A customer-added NetSuite field that cannot be found is mentioned to the user instead of ending the run with a hard failure. These are the edge-case rules that the Claude for Manufacturing plugin gives Claude in its `data-consolidate` skill, which joins a plant's files and connector data.